**Model requests with no new user message behind them**

Why might a session make another model request when the user has sent nothing new? One cause in Claude Managed Agents (beta) is the agent reading what its scripts produced. A fresh request is possible on each occasion that a script gives output. This applies to sessions created with async tools turned on, the setting under which the agent writes short scripts to make tool calls and keeps working while those calls run.